`human_review_not_available` is an HTTP 400 error that the Claude API's beta Create Workspace endpoint (`POST /v1/organizations/workspaces`) returns when human review can't be set as requested on the Workspace. Human review here is the `inference_data_privacy.human_review` setting, which controls whether Anthropic's human review applies and requires `efs-2026-10-01` in the `anthropic-beta` header. The request changes nothing. The error's `message` explains what to do instead.